**Exercise: Find the Weak Spots in a Gardening App's Tools**

A gardening app sends the Claude API a list of tools, meaning functions that Claude can ask the app to run. One definition is shown below. The same request also carries every other tool the company has ever written, including ones for invoicing and staff scheduling.

```json
{
  "name": "weather",
  "description": "Weather",
  "input_schema": {
    "type": "object",
    "properties": {
      "location": {
        "type": "string",
        "description": "City and state, e.g., San Francisco, CA"
      }
    },
    "required": ["location"]
  }
}
```

Identify three things to change before reading on.

**Answer 1: the name.** `weather` could mean a forecast, a historical record or present conditions. Tool names should be specific, and `get_current_weather` is the better name because it states both the action and the subject.

**Answer 2: the description.** One word tells Claude almost nothing. Claude leans heavily on the description to work out when a tool applies and how to use it, so the text needs detail on both points. A stronger version reads: "Get current weather for a location. Call this when the user asks whether conditions right now suit watering or planting. Pass the city and state."

Answers 1 and 2 belong together. A specific name and a detailed description are two improvements available inside the definition itself, and neither requires touching the code that runs the tool.

**Answer 3: the surrounding list.** Invoicing and scheduling tools have no role in a conversation about seedlings. Too many tools can confuse the model, so the request should carry a focused set that matches what gardeners actually ask about.